**Which AWS account, bucket and region an External Storage uses**

The AWS account, bucket and region behind an External Storage entry can be read from the listing that the Claude API's beta endpoint `GET /v1/organizations/external_storage` returns. The example response for List External Storage gives `"111122223333"` as `account_id`, `"acme-safety-retention"` as `bucket_name` and `"us-east-1"` as `region`, next to `type: "aws"`. These fields are not at the top level of the record; they are grouped in the object named `provider_config`.